**Metal in Claude: which tools cover companies and deals?**

Six of the tools in Metal's Claude marketplace listing cover those two kinds of records. Four are for companies:

- `list_companies`
- `search_companies`
- `list_company_tags`
- `get_company`

Two are for deals:

- `search_deals`
- `get_deal`

The two sets are not symmetrical. Companies have list, search and get tools plus one for company tags, while deals have a search tool and a get tool. Metal, whose tagline is "Access your deal intelligence," lets users search their firm's companies, deals and other records from Claude, and its listing names reviewing deal context and finding relevant firm history among its uses.